A `tool_result` block returns a tool's output to Claude in the Claude Cookbook "Tool evaluation" notebook (September 10, 2025, `anthropic` Python SDK, `claude-sonnet-4-6`). It sits in a message with the role `user` and refers to the request through `tool_use_id`. The request, `tool_use`, is the first content block of that type in the response:

```python
tool_use = next(block for block in response.content if block.type == "tool_use")

messages.append({
    "role": "user",
    "content": [
        {"type": "tool_result", "tool_use_id": tool_use.id, "content": tool_result}
    ],
})
```

Here `tool_result` is the value the tool produced.